**Q: If tools were added or removed during messages that the Claude API later summarized, where is that recorded?**

Under the compact-2026-09-04 beta of the Claude API's Messages API, it is recorded in the `tool_changes` array of the `compaction` block, the summary that stands in for those messages. The array holds `tool_addition` and `tool_removal` blocks, which take the request's `tools` to the tool set in effect when the summarized messages end. Send the block back unchanged. If you send `tool_changes` back as `null` or `[]`, it means absent.

```json
"tool_changes": [
  {
    "type": "tool_addition",
    "tool": {"type": "tool_reference", "name": "get_weather"}
  }
]
```

The field is not always present: it is absent when the summarized messages held no tool block or the server did not record the changes.